A marketing lead pays for Claude Pro, and so do several writers on her staff. During campaign weeks they keep running out of chats before the day's drafts are done, and she wonders whether moving everyone to a group subscription would give each person more room or would simply put the same allowance on one bill.

Each person gets more. The Claude Team plan, which Anthropic announced on May 1, 2024, provides greater usage per user than the Claude Pro plan. Anthropic said this enables every teammate to significantly increase the number of chats they can have with Claude. Because the increase applies per user, each of her writers on the Team plan would have a larger allowance than on Pro.